`json.dumps(value, ensure_ascii=True, indent=2)` renders a value as indented JSON with every character outside printable ASCII escaped. In Anthropic's Python SDK it suits approval prompts for the beta browser toolset, where a `confirm` callable shows a person the page URL and the call input, both of which can carry text from the page. The TypeScript counterpart combines `JSON.stringify(value, null, 2)` with a `.replace()` that rewrites each such character as a `\u` escape.

```python
import json

def shown(value: object) -> str:
    return json.dumps(value, ensure_ascii=True, indent=2)
```